Running low on tokens is treated as normal when Claude assembles the final initiation report in Anthropic's initiating-coverage skill. The guidance reads: "If running low on tokens, that's expected and acceptable for this task. Keep going." A complete, professional report is the goal, and Claude is told to spend however many tokens that takes. This allowance is stated for one task, Task 5 (Report Assembly), whose workflow file is part of the equity-research plugin in the anthropics/financial-services repository on GitHub.